**`skills` in `anthropic_beta_bedrock_agent`**

`skills` is a read-only list on the `anthropic_beta_bedrock_agent` data source, through which the Anthropic Terraform provider reads a Managed Agents agent on Amazon Bedrock. It describes the folders of skills available to the agent. The list's nested schema has two read-only attributes: `s3_mount`, for an S3 folder mounted in the sandbox, and `sandbox_path`, for a folder given by its absolute path.

```
skills.s3_mount      (Attributes)
skills.sandbox_path  (Attributes)
```